**Limiting outbound traffic for a runner on a Linux VM**

When a Claude Code self-hosted runner runs directly on a Linux VM and should reach the network only through the self-hosted Agent Proxy (public beta), you restrict its outbound traffic on the VM with nftables. The example ruleset makes three assumptions: the runner's user is named `claude`, the `nftables` package is installed, and the traffic doesn't come from containers, which the ruleset does not match. As root, save it under the path `/etc/claude-runner-egress.nft`. Its rules live in an nftables table called `inet claude_runner`.